**Q: I figured that Microsoft Foundry, AWS and Google Cloud each have their own identifiers for Claude's experimental features. Should I build a lookup table?**

A table that translates names isn't needed. A Claude beta feature has the same name on every platform that accepts it. What varies is support: not every platform accepts every beta.

These four platforms take the names in the `anthropic-beta` header, just as the Claude API does:

- Claude in Microsoft Foundry
- Claude Platform on AWS
- Claude Models on Google Cloud (Anthropic managed)
- Claude Models on Google Cloud (Google managed)

Amazon Bedrock depends on the API you call. Its `bedrock-mantle` endpoints use the header too, while the InvokeModel API reads an `anthropic_beta` array from the request body.